A Claude Code plugin folder holds copies of the pieces of a working `.claude` directory, and nothing has to be rewritten. The layout looks like this:

```text
svg-splitter-review/
├── .claude-plugin/plugin.json
├── skills/<skill-name>/SKILL.md
├── agents/<agent-name>.md
├── hooks/hooks.json
└── .mcp.json
```

The manifest at `.claude-plugin/plugin.json` is optional. Claude Code discovers the components by directory convention. Hooks come from `settings.json`, whose `hooks` object is copied into `hooks/hooks.json`.